A type switch in a music library organizer hit a block it had no case for while the assistant worked through several tool calls: `connector_text`. On the Claude API, a `connector_text` block holds the text that some responses have between tool calls. Not every response includes one, so the parser should treat it as optional.

Its handling matters when the organizer uses server-side fallback, the beta (`server-side-fallback-2026-07-01`) that retries a refused request on another model. After a refusal partway through a stream, a `fallback` block marks the handover. A `connector_text` block placed before the last `fallback` block is left out when the turn is sent back, and one placed after it is kept. An ordinary `text` block differs, since it stays in either position, so the two types shouldn't be merged in storage. Resumable Messages requests follow different rules.